A map of nearby maestros (skilled tradespeople) filtered by trade and a WhatsApp message drafted by a second agent are the last steps for someone who needs a home repair. Before them comes a structured diagnosis covering what is broken, the material, a severity rating from 1 to 5, and budget and time estimates, which Claude produces after streaming its reasoning live with animated bounding boxes over the user's photos. The inputs are those photos, a voice or text description, and a location. This workflow belongs to MaestrIA, the "Keep Thinking" Prize winner at the Built with Opus 4.7 Claude Code hackathon.